**Which tools does the Paxton Legal Research connector give Claude?**

The Paxton Legal Research connector on the Claude marketplace lists five tools:

- `get_citator_info`
- `get_source_text`
- `search_administrative_decisions`
- `search_case_law`
- `search_legal_research`

Three of the names begin with `search_` and two with `get_`. The connector as a whole is read-only and cannot edit or upload documents. Paxton describes it as a way to search U.S. statutes, regulations, rules, case law, and indexed EEOC and NLRB decisions, to retrieve full source text, and to inspect case citation relationships and available status information.